Diana Naidoo, an operations analyst, once assembled study material from several tools: a plain-language explanation from one, a dense spreadsheet from another, and a diagram pitched at graduate students from a third. Switching between levels cost her more effort than the concept did.

Running the whole job in one Claude conversation avoids that mismatch. Claude Opus 5.5 stays persistent across the full sequence: it asks diagnostic questions, identifies the misconception, explains from that gap, and then creates the artifacts. Its writing keeps pace as it goes, so the explanation, the interactive lesson, the workbook and the concept map share one consistent voice, calibrated to what Diana actually understands. She describes the concept and her starting point, answers Claude's questions, and asks for the three artifacts.